**Labeling Claude Code telemetry by department or team**

To attach your own labels to Claude Code's OpenTelemetry data, for example `department` or `team.id`, set them as keys in the `OTEL_RESOURCE_ATTRIBUTES` environment variable. Metrics and events both carry those keys as attributes. No additional opt-in is needed, since the variable that governs their inclusion is true by default. That controlling variable is `OTEL_METRICS_INCLUDE_RESOURCE_ATTRIBUTES`.